Cron expressions are easy to get wrong, and a developer at a museum-membership service wants a setup script to confirm that the renewal-reminder job will fire when intended. The first idea was to pull in a cron-parsing library and compute the dates locally.

Claude Managed Agents (beta, header `anthropic-beta: managed-agents-2026-04-01`) already returns them. A deployment is the resource that fires agent sessions on a schedule, and the response to a CreateDeployment request includes these fields:

- `status`
- `paused_reason`
- `schedule.upcoming_runs_at`, which gives the next fire times

After calling `client.beta.deployments.create` in Python or TypeScript, the script can print `upcoming_runs_at` from the returned `schedule` object and compare those times with the intended ones. Logging `status` and `paused_reason` from the same response records the deployment's state at creation. If the times are off, `client.beta.deployments.update` is the method for updating a deployment.